Assistants and schedulers are two collections under a user in the Zoom Users API. The partner-built Zoom plugin in Anthropic's knowledge-work-plugins repository shows that assistants can be listed, added and deleted, while schedulers can only be listed and deleted; no POST is listed for schedulers. Each collection also has a path for deleting a single entry by its ID.

```
GET, POST, DELETE  /users/{userId}/assistants
DELETE             /users/{userId}/assistants/{assistantId}
GET, DELETE        /users/{userId}/schedulers
DELETE             /users/{userId}/schedulers/{schedulerId}
```